**I'm new to the Claude Usage and Cost Analytics API. What parameters make a sensible first token breakdown for cost work?**

Call the usage endpoint grouped by model, in one-day buckets:

```
GET /v1/organizations/analytics/usage
  group_by[]=model
  time_bucket_width=1d
  limit=1000
  starting_at=<a UTC midnight>
  ending_at=<a UTC midnight>
```

`group_by[]=model` separates the counts by model, and `time_bucket_width=1d` splits them by day. Put both ends of the range, `starting_at` and `ending_at`, on midnight UTC rather than your local midnight. The result is the token profile, showing where your organization's tokens go. The request needs a Usage and Cost Analytics credential, which individual accounts lack, and it consumes no tokens.